Four verdicts are available at the end of an AI impact assessment: APPROVED, APPROVED WITH CONDITIONS, CHANGES REQUIRED and NOT APPROVED. The chosen verdict is followed by a checklist of pre-deployment conditions naming an owner and deadline, then a yes or no on privacy review. A yes points to `/privacy-legal:pia-generation`, provided that plugin is installed. A sign-off with name and date comes last. This is Section 9, Recommendation, in the default template of aia-generation, a skill in the ai-governance-legal plugin from anthropics/claude-for-legal.